**Before we connect Infor M3 to Claude for Manufacturing, I'd like to know: what could the M3 server change, and does the plugin use any of that?**

The M3 server exposes a range of write transactions. According to the plugin's ERP connector file, they can add, change and delete customer orders. For work orders they can create, hold, split, reschedule and delete. They can also approve and change purchase orders, change item prices, confirm pick lists and release orders. The file says none of these is ever called by the plugin's skills. The skills are limited to the M3 calls in the file's record-by-record table, whether or not a user gives approval.